**I count my stock on a clipboard and don't have Shopify or anything hooked up. Is the restock skill in Anthropic's Small Business plugin useless for me?**

No. The restock skill, found at `small-business/skills/restock` in the anthropics/knowledge-work-plugins GitHub repository, treats a sales CSV plus a stock count as a fully supported input. Its reasoning is that many businesses count on a clipboard, and "that is legitimate data."

On this fallback path you get the same results as a connected business for sales velocity (how fast each item sells), stockout dates, reorder sizing, the purchase order and the vendor email. The one change is the bookkeeping entry, which comes out as an import file.